**MultiVI: different cell counts between modalities**

MultiVI is an scvi-tools model whose troubleshooting entry deals with two modalities, RNA and ATAC, held in `adata_rna` and `adata_atac`. When they contain different numbers of cells, the scvi-tools troubleshooting guide in Anthropic's Bio-Research plugin (anthropics/knowledge-work-plugins) says to ensure the same cells appear in the same order, by intersecting the cell names and subsetting both objects.

```python
common_cells = adata_rna.obs_names.intersection(adata_atac.obs_names)
adata_rna = adata_rna[common_cells].copy()
adata_atac = adata_atac[common_cells].copy()
```